**When a plain click does not open a link in Claude Code**

Hold Cmd while clicking on macOS, or hold Ctrl while clicking, to open a URL that Claude Code shows. A click without the modifier stopped being enough on June 17, 2026, when release 2.1.181 aligned link handling with native terminal behavior. This requirement belongs to fullscreen mode in Claude Code.